"Subscribe & Use" is Step 3 of the three-step pattern in the SDK architecture guide for the Zoom Video SDK for Linux. That guide belongs to the video-sdk skill of the partner-built Zoom plugin in the anthropics/knowledge-work-plugins repository. The step follows Step 1, getting a singleton or helper, and Step 2, implementing a delegate. It divides into three sub-patterns. Pattern A controls your own streams via Helpers, Pattern B receives data from others via Pipes, and Pattern C injects custom data via Virtual Devices.